Amara manages Claude for M365 at a construction company and wants interns blocked from creating skills while staff keep that ability. She wrote `disabled_features` onto the interns' directory profiles as extension attributes, but the interns can still author skills.

Her tenant signs in through Anthropic's Microsoft Entra application, the default, which passes only eight gateway, Bedrock, and Vertex AI connection keys from extension attributes. Every other key, including `disabled_features` and the Foundry direct keys, has to travel another way. Placed in the manifest, a value applies to everyone who receives that manifest. To vary it per user, Amara returns it from a bootstrap endpoint, a service she builds with `/claude-for-msft-365-install:bootstrap` that supplies per-user configuration. For interns, the endpoint returns `disabled_features` as a JSON array containing `skills.authoring`, which blocks creating, editing, and uploading skills but leaves admin-provisioned skills runnable.